"The timetable lookup came from my server, not from the passenger, so whose message is it?" A developer writing a ferry-schedule assistant in Python has run the function Claude asked for and is unsure where the output belongs in the conversation.

In a manual tool loop on the Claude Messages API, tool results travel under the `user` role. They are placed after the assistant turn that requested them, which is appended first as `response.content`:

```python
if response.stop_reason == "tool_use":
    tool_results = execute_tools(response.content)
    messages.append({"role": "assistant", "content": response.content})
    messages.append({"role": "user", "content": tool_results})
```

Here `stop_reason == "tool_use"` signals that Claude is calling a tool, and `execute_tools` is the developer's own function. The extended `messages` list then goes into the next `client.messages.create` call. The SDK tool runner formats results automatically in most cases; neither it nor this basic manual pattern supports async tools.